A review queue for Claude Enterprise spend limit increase requests has to cope with missing numbers in two situations. On requests already resolved as `approved` or `denied`, the Spend Limits API supplies no spend context, and the field for it is `null`. On `pending` requests, the member's current effective limit and period-to-date spend are normally present as live values, but `null` might appear when they could not be computed. Both figures sit in the request's `spend_summary`, which exists to help the admin decide.